**Decision guide: is this oddity in claude-for-legal yours to fix?**

Contributors to Anthropic's claude-for-legal repository, a Claude Code plugin marketplace for legal workflows, may come across inconsistencies that look like mistakes. The root CLAUDE.md, which gives guidance for working on the repository, lists three of them under the heading "Things to leave alone". Each has its own diagnosis.

**You notice that the plugins' `.gitignore` files are not identical.** Each plugin directory has its own `.gitignore`, and these files differ slightly from one plugin to the next. CLAUDE.md's verdict is hedged: "Probably intentional; ask before unifying." Raise the question first, and do not merge them into one version on your own initiative.

**You find a plugin with no `hooks/hooks.json`.** That file holds a plugin's hook configuration, and two plugins lack it. Nothing needs repair, because hooks are optional and CLAUDE.md states that the missing files are not a bug.

**You see a plugin template point to `references/`, but the plugin has no such directory.** The `references/` directory holds shared templates and exists only at the repository root. It is not shipped inside any plugin directory, even though several of the plugins' own `CLAUDE.md` templates refer to it as if it were. The root CLAUDE.md calls this "a known gap, not a thing to silently move."

The three cases therefore carry different labels: the `.gitignore` differences are probably intentional, the absent hook files are not a bug, and the `references/` mismatch is an acknowledged gap.